**What does the S&P Global plugin for Claude actually do?**

The S&P Global plugin, listed in the Claude Marketplace, provides financial data and analytics skills. Its listing names three kinds of work that those skills cover: company tear sheets, industry transaction summaries and earnings call previews. A tear sheet, in the listing's example, is a cleanly formatted document on one company, while the transaction summary digests deal activity across a sector and the preview prepares a reader for earnings before they are released. The listing's example outputs for all three are sourced from S&P Capital IQ. It also says that more skills are coming soon.